**Q: My manager worries that once we add the Supermetrics plugin to Claude, it will start editing our campaigns on its own. That's how it works, isn't it?**

No, not according to its listing. The Claude marketplace page for Supermetrics Ads & Marketing Analytics states: "Read-only analysis; changes need your OK." Analysis reads your marketing data without altering it. The listing does include features that act on accounts, such as campaign management and scheduling social posts, but it says the user has to approve changes. Several components carry the same limit in their own descriptions: ad-fatigue and budget-pacing are marked "Analysis only", and portfolio-analyst is described as a read-only health sweep.